Control over a deck that Claude generates comes from describing it slide by slide. A prompt can state how many slides to make, then set each one's title, content and layout, for instance two columns with key metrics on the left and a bar chart on the right, or a pie chart of sector allocation. One closing sentence covers the overall design. The Claude Cookbook's 5-slide investment committee example takes this approach with Anthropic's PowerPoint skill, `pptx`.